SEP-991, a Model Context Protocol (MCP) proposal created on 2025-07-07 and now in Final status, assesses distributed denial of service (DDoS) as a risk of OAuth Client ID Metadata Documents. With this mechanism a client's ID is an HTTPS URL that an authorization server fetches, so an attacker could aim a pool of authorization servers at a non-MCP server. SEP-991 considers this an unlikely choice for attackers. The fetch adds no amplification, since the attacker's request uses roughly the same bandwidth as the request sent to the target, and each authorization server can cache fetch results aggressively.